The `assets/` directory of the Claude Cookbook's "Cost Optimization on the Claude API" notebook holds four CSV files of synthetic data: `claims.csv`, `repair_parts.csv`, `damage_photos.csv` and `prior_claims.csv`. The Python notebook reads each one with `csv.DictReader`, and the data becomes the environment context that its claims adjuster agent works with. This mocks a real production backend without the underlying infrastructure.

```python
with open("assets/claims.csv") as f:
    CLAIMS = {r["id"]: r for r in csv.DictReader(f)}

with open("assets/repair_parts.csv") as f:
    PARTS = list(csv.DictReader(f))
```